For retrieving product analytics data, Claude has tools named for funnels (`get_funnel`, `get_funnel_sessions`, `get_managed_funnels`), opportunities (`get_opportunities`, `get_opportunity`, `get_opportunity_stats`) and metrics (`get_metric`, `get_multi_metric_sessions`), plus `get_dashboard`, `get_journey`, `get_pages` and `get_segment`. For discovery it has `discover_groups` and `discover_org_context`. These fourteen tools belong to the Fullstory connector listed on the Claude marketplace.